**Is prompt caching available when an OpenAI SDK calls Claude?**

Prompt caching is not supported in the OpenAI SDK compatibility layer, the feature that lets an official OpenAI SDK send requests to Claude models. Using it requires the native Claude API. Prompt caching belongs to the full Claude API feature set, alongside PDF processing, citations and thinking, and the native interface is the way to access that whole set.